**My parser expects Unix epoch numbers for when a compliance group was created and modified. Is that what the Claude API sends?**

No, both timestamps arrive as strings. In the Get Compliance Group response (`GET /v1/compliance/groups/{group_id}`), `created_at` is the time the group was created and `updated_at` is the time it was last updated. Each is a date-time string in RFC 3339 format:

```json
"created_at": "2025-03-12T18:22:41.123456Z",
"updated_at": "2025-03-14T09:05:17.456789Z"
```

Switch to an RFC 3339 parser that accepts fractional seconds like those shown. Either field can also be null, so check for a missing value in both `created_at` and `updated_at` before parsing them.